**Several messages in my Claude Compliance API local session export have the identical timestamp, and one group is split across two pages. Is that a bug?**

Both are expected. The `data` array from `GET /v1/compliance/apps/sessions/local/{local_session_id}/messages` contains objects with `type: "compliance_local_session_message"`, arranged in call order: oldest call first by default, newest call first with `order=desc`. Each has a `created_at` timestamp in RFC 3339 format, in UTC.

All messages from one call carry that call's timestamp, and they follow each other in transcript order. A page boundary can fall between them, so the end of a page doesn't mean a call's messages are complete. Keep the order in which the endpoint returned them, since the shared timestamp can't order messages within a call.